# Design note: a model picker built on the Agent SDK (TypeScript)

An app that lets users change models mid-session calls the Agent SDK's `setModel()` method. These decisions cover how the picker handles Claude Code's refusals.

**Build the list from the SDK.** In the TypeScript SDK, `supportedModels()` lists the models that the session can switch to, so the picker draws its choices from it.

**Send aliases or IDs, never labels.** On the Anthropic API, a string that can't be a model ID, such as the display name `Sonnet 5` or an empty string, gets the "is not a recognized model id" error, and only such strings get it. The check is narrower on other providers and behind a gateway or custom `ANTHROPIC_BASE_URL`, where an empty string alone triggers that error. Claude Code can still write its unrecognized-model diagnostic line at request time, whatever the provider.

**Keep showing the old model after "not found".** When Claude Code can't confirm that the named model exists, `setModel()` fails with a message like `Model 'claude-opus-9' not found`. The session continues on its previous model, so the picker reverts its selection.

**Offer a retry after a timeout.** Claude Code confirms the model ID with a request to the API endpoint. If that request gets no answer within 15 seconds, the session keeps its current model and the message reads:

```text
Couldn't confirm model "claude-sonnet-5" with the API, so the model was not changed. Try again, or run /model to see available models.
```

The remedy is to switch to the model again. Repeated failures call for checking that Claude Code can reach the API endpoint, so the picker says so after a failed retry.